**Turning on dark mode in Claude**

*Dark mode in Claude. How?*

It takes three steps in the Claude app:

1. Log in to your account, then click your initials or name in the lower left corner.
2. Go to Settings > Appearance. In the older Settings layout, the place to go is Settings > General.
3. Find Theme and select Dark next to it.

Going back to a bright background works the same way: return to Theme and select Light. A third choice, System, is listed beside those two, so the full set you will see is System, Light, and Dark.